# Architecture Decision Record: How Our Service Learns About Workflow Runs

**Status:** accepted. **Product:** Claude Managed Agents (beta, header `managed-agents-2026-04-01`).

**Background.** With dynamic workflows turned on, an agent can write a workflow, a program that runs many agents and combines their results. One execution of it is a workflow run. Our service must know which runs are open in each session and which threads work for them.

**Option rejected: webhooks.** Run events don't trigger webhooks, so a webhook endpoint would never hear about a run.

**Option chosen: the session's events.** Run events come on the session's event stream, which is the stream of the primary thread. Listing the session's events returns them too. We use the stream for live updates and the list for reading a session later. Status events from the run's threads travel on that stream as well, and each one names its thread in `session_thread_id`.

**Rules that follow.**

1. Key all run state on `workflow_run_id` (`wrun_…`), which every `workflow_run.*` event includes. The value is `null` in only one case: a `workflow_run.error` sent when no run was created.
2. Assign a thread to a run when the thread's `session.thread_created` event carried that run's `workflow_run_id`.
3. On `workflow_run.created`, record the run as open, display its `name`, and store `phases` as the yardstick for progress. The list is always there but can be empty. Its entries have `id`, `name` and `description`, and a `description`, on the run or on a phase, is `null` when the workflow supplies none.
4. Keep the run open until `workflow_run.status_ended`, whether it is running or idle in the meantime. The events between those two report work starting or resuming (`status_running`), pauses (`status_idle`), phases (`phase_started`, `phase_ended`) and errors (`error`), and none of them closes the run.